To see whether a plugin repository imports cleanly into Claude Enterprise, an engineer at a furniture maker connects it in claude.ai, watches what breaks, then deletes it again. He has two repositories left to try: a public one on GitHub and a private one.

The Plugins API offers a dry run instead. Two endpoints report what a synchronization of marketplace content would do, and neither connects or stores anything:

- `POST /v1/organizations/plugin_marketplaces/validate_repository` reads a public GitHub repository, so it suits the first case.
- `POST /v1/organizations/plugin_marketplaces/validate_archive` reads a `.zip` of the marketplace directory that the caller uploads. It is the choice for anything `validate_repository` cannot read, such as a private repository or one on another host.

Both accept an Enterprise Admin API key with `read:plugins` or `write:plugins`, and they are available to Claude Enterprise organizations only.